**Taking back Claude's ability to send mail**

After a pilot ends, a tenant administrator decides Claude Desktop should no longer send email for staff. She unticks one box and assumes she is finished.

Revoking a Microsoft Graph permission from the Microsoft 365 connector in Claude for Government, `Mail.Send` in her case, takes three steps:

1. Clear it under **Access** on every **Microsoft 365** card that uses the Entra application.
2. In the Entra admin center, remove it from the app registration's **API permissions**.
3. Revoke it under **Enterprise applications** > the application > **Permissions**.

A permission on the **User consent** tab was approved by members themselves, and for those she follows Microsoft's own steps for managing application permissions.

The change is not immediate. Claude can keep using the revoked permission until the member's current access token expires, up to about 28 hours later. Revoking the member's sessions can stop it sooner.